# Decision guide: do your hooks need Python or TypeScript?

The Claude Agent SDK lets an application register hooks, which are callbacks that run on agent events. The events cover many stages of execution, but the two SDK languages don't offer the same set. List the events that a project needs before choosing a language.

**Either language works if these ten are enough:**

- `PreToolUse`, `PostToolUse`, `PostToolUseFailure`
- `UserPromptSubmit`
- `Stop`
- `SubagentStart`, `SubagentStop`
- `PreCompact`
- `PermissionRequest`
- `Notification`

Every other hook event is TypeScript-only.

**Tracking parallel work.** Both languages fit. `SubagentStart` fires when a subagent initializes, which lets you follow parallel tasks as they spawn. `SubagentStop` fires when a subagent completes, which lets you aggregate the results.

**Preserving or inspecting a compacted conversation.** The answer depends on which side of compaction matters. `PreCompact` fires on a compaction request and can archive the full transcript before it is summarized, in Python or TypeScript. `PostCompact` fires once compaction completes and can log the generated summary, but only the TypeScript SDK has it.

**Running code at session boundaries.** Choose TypeScript. All three session lifecycle events are missing from the Python SDK:

| Need | Event | Trigger |
| - | - | - |
| Initialize logging and telemetry | `SessionStart` | Session initialization |
| Clean up temporary resources | `SessionEnd` | Session termination |
| Run initialization tasks | `Setup` | Session setup or maintenance |

As an example, an agent that counts subagents and saves transcripts ahead of compaction can be written in Python. Once it also has to record the summary that compaction produced, or remove temporary resources through a `SessionEnd` callback, it needs the TypeScript SDK.